**The sandbox egress boundary and package installs in Claude Tag**

The egress boundary of the Claude Tag sandbox is the point where outbound downloads can be blocked. Package managers such as `apt`, `pip`, `npm`, and `dotnet` reach their default registries from the sandbox, but downloads from other hosts may be stopped. For project dependencies, the standard package manager with its default registry is therefore preferred over a vendor install script or a third-party package source. If another host is required, an Owner or a Claude Tag admin can allow it by adding a domain entry on a bundle.